AWS CloudTrail is one of the troubleshooting tools for Zoom Video SDK BYOS (Bring Your Own Storage), which uploads cloud recordings directly to your Amazon S3 bucket. The BYOS guide in the partner-built Zoom plugin of Anthropic's knowledge-work-plugins repository recommends looking there for `AssumeRole` or `PutObject` errors. Its example command looks up events whose name is `AssumeRole`:

```bash
aws cloudtrail lookup-events \
  --lookup-attributes AttributeKey=EventName,AttributeValue=AssumeRole
```